Three hours into a migration session in Claude Code, a data engineer named Priya wants to add a teammate's bundle of review commands and hooks. She holds off, worried that Claude will have to reprocess the whole conversation. That bundle is a Claude Code plugin, and her worry depends on what it contains. Claude Code's prompt cache lets each request reuse the unchanged start of the previous one, and the cost of enabling or disabling a plugin depends on its component types. Skills, commands, agents, hooks, monitors and themes never invalidate the cache. Claude Code appends their content after the existing conversation, so the next request pays only for that new content and reads everything before it from the cache. A plugin made only of commands and hooks is safe for Priya to enable now. Plugins that provide MCP servers follow different rules.